A kayak rental outfit is rebranding, and its reservation vendor is moving from a login pair to a header token. The developer hopes one edit can fix the label on Claude's stored secret and switch the login style.

Only the label can be edited in place. An update through the Claude Tag API (beta, available to Claude Enterprise organizations only) keeps every field that is left out, so this body for `POST /credentials/{credential_id}` replaces the name and nothing else:

```json
{"display_name": "River rentals reservations"}
```

The login style is the credential's `type`. Any `auth` object sent in an update must include that `type`, and its value can't change. Going from `basic` to `bearer` means removing the old credential with `DELETE /credentials/{credential_id}` and adding a new one with `POST /credentials`, both under the Bundle's URL.